**Claude Code shows `Your ANTHROPIC_API_KEY belongs to a disabled organization · Unset the environment variable to use your subscription instead`. Exact commands, please?**

Unset the variable in your shell, then start Claude Code again. On macOS or Linux:

```bash
unset ANTHROPIC_API_KEY
claude
```

In Windows PowerShell:

```powershell
Remove-Item Env:ANTHROPIC_API_KEY
claude
```

Once Claude Code is running, enter `/status` to confirm which authentication method is now active. These steps fit the form of the message that includes `to use your subscription instead`. To make the change permanent, also remove the variable from your shell profile, or on Windows check your PowerShell profile at `$PROFILE` and your User environment variables.